**Q: The Claude Code Managed Settings API just gave me a 400 with `cmek_feature_unsupported`. I have no idea what that refers to. What's wrong, and what can I do?**

That error means the stored settings document currently cannot be read or replaced. Your options depend on whether you still need those settings. If you do, contact support. If you no longer need them, delete the RBAC Group's settings or clear the default settings, whichever applies. The beta API has a call for each:

```
DELETE /v1/organizations/claude_code/managed_settings/rbac_groups/{rbac_group_id}
POST /v1/organizations/claude_code/managed_settings/rbac_group_default
```

The `POST` clears the default when you give it `null`. The error's `details` object is of type `BetaCMEKFeatureUnsupportedErrorDetails`.